An endpoint manager at a hotel group wants front-office staff to pick their work account from the operating system's own Microsoft dialog when they open Claude, with no browser tab and no code to type.

The broker flow of Claude Desktop on 3P (third-party) with Microsoft Foundry works that way: it signs in through the operating system's native Microsoft identity broker and opens the native account picker. She sets `inferenceFoundryAuthFlow` to `broker`, then completes two items under **Authentication** on the Entra ID app registration:

- Enable **Allow public client flows**.
- Add the platform's broker redirect URI under **Mobile and desktop applications**.

Like the other two flows, this one needs the **Azure Cognitive Services** **Delegated** permission **user_impersonation**. Unlike the device-code and browser flows, which need no per-device preparation, the broker flow requires each device to meet the identity broker's platform requirements.